Cache settings can be attached directly to a retrieved document that is sent to Claude for citation. In the Claude API, the settings take the form of an object such as `{"type": "ephemeral"}`, placed at the same level as the block's `source`, `title` and `content`. A `search_result` block is valid without it; the optional field that holds the object is `cache_control`.